**Claude Opus 5.6 returned a publication date for an article that has no date anywhere in its text. Is my structured outputs schema to blame?**

Probably, if the date field is required. When a schema for structured outputs or strict tool use demands a value that the source text lacks, Claude Opus 5.6 can make one up or fail to match the schema, and retrying might not help. Make the field optional, or let it be `null`.

Telling the model in the prompt to return `null` works only if the schema allows it. Write that as an `anyOf` of the original schema and a null type, in place of `nullable`:

```json
{"anyOf": [{"type": "string"}, {"type": "null"}]}
```